# Incident write-up: the breaker that never reset

*An illustrative case from a Claude Enterprise organization running Inference hooks, which hold content for a verdict from the organization's AI security server. File checks (beta) and **Send file content** were on, and **Block the request** was selected.*

**Trigger.** A design team uploaded many large files. The server's body limit was too low, so it answered with HTTP `413`, which Inference hooks treat as a failure. The repeated failures tripped the circuit breaker.

**Spread.** Employees who had uploaded nothing were blocked as well. File check failures feed the same breaker as prompt and tool call failures, and a trip suspends all check types.

**Wrong turn.** Suspecting a signature problem, an Owner clicked **Rotate secret** under **Request signing**. Rotation offers no overlap: the new secret is displayed once, the old one becomes unretrievable, and requests are never signed with both. The team had to install the new secret on the server, and a rotation also means handling any requests that briefly arrive under the previous secret.

**Long wait.** Engineers raised the body limit and waited for the breaker to reset itself. It stayed tripped. Automatic recovery runs only while Inference hooks settings are untouched since the trip, and rotating the secret counts as a change, so the recovery checks had stopped.

**Resolution.** With the server fixed, the Owner turned **Enforce verdicts** back on, which reset the breaker.

**Follow-ups.**

1. Keep the server able to accept the full request size. If that can't be sustained, lower **Largest file size (MB)** so file frames stay below the server's limit.
2. After any settings change made during a trip, fix the server and reset manually with **Enforce verdicts**.
3. Read the **Recent errors** list first, where a `DlpWebhookStatusError` entry can show the HTTP status and request body size.